**When tres-settings-management applies**

The `tres-settings-management` skill in the TRES Finance plugin for Claude Code is meant for questions about org settings, platform settings, configuration and feature flags. It also covers enabling or disabling platforms, balance diff, commit strategy, cost basis, ERP, pricing, sync boundaries, and any other operation that reads or writes a setting. Among its listed trigger phrases are "get settings", "update settings", "enable platform", "disable platform", "cost basis strategy" and "set min sync date".